A regular expression in a cosmetics company's review service strips trailing digits from an identifier to detect when Claude searches the web for competitors' launches. A second rule matches a group name that someone saw once in a log. Neither approach is sound.

The company runs an AI security server for Inference hooks, which only Claude Enterprise organizations can use. In a tool call frame, the request for a verdict on Claude's tool calls, `tool_info.tool_type` is the versioned type of a tool that Anthropic defines. It appears on every platform tool and some client tools. The value should be matched exactly, with no name or date parsed out of it, as this Python does:

```python
is_search = block["tool_info"].get("tool_type") == "web_search_20250305"
```

The second rule reads `tool_info.toolset_name`, a name for the server or group of tools that the tool belongs to. It is present on some tools only and isn't a stable identifier.